Members of a model-railway club want their layout assistant to keep adding and revising notes, but never to drop one for good. The developer, working in Go, worries that blocking removals will also block saving.

It won't. In Claude Managed Agents (beta) self-hosted sandboxes, the `EnvironmentWorker` option `MemorySyncDeletions` (`memory_sync_deletions` in Python, `memorySyncDeletions` in TypeScript) decides only whether a file the agent deletes locally is also deleted from the memory store. Uploads and downloads are unaffected by every value.

The default, `environments.MemorySyncDeletionsEnabled` (`"enabled"` in Python and TypeScript), deletes the memory from the store once a later sync confirms the file is still gone. The club needs `environments.MemorySyncDeletionsDisabled` (`"disabled"`), which never deletes from the store. Set it where the worker is constructed. The `ant` CLI worker always uses the default.